A software vendor sells a white-label chat widget and maintains a comparison sheet of the Claude features it uses. A new release lets site operators change the bot's tone partway through a conversation, and the sheet has a HIPAA column to complete for the underlying feature.

Under the hood, the release uses mid-conversation system messages. These are `role: "system"` entries appended to `messages` in the Messages API, so that a new operator instruction takes effect without editing the top-level `system` field or invalidating the cached prefix. Their HIPAA status is "eligible". The applicable endpoint is `/v1/messages` used with `role: "system"` messages, so the vendor can note that endpoint beside the entry. The neighboring zero data retention column also reads "eligible", with the caveat that restrictions apply to Covered Models. The feature runs on select models, among them Claude Haiku 5.5 and Claude Opus 5.6.